A code-review bot lowers how hard Claude works on small diffs and raises it on risky ones, all inside one cached review thread. The developer has two questions: whether switching levels hurts reuse, and whether a refactor that now spells out the default level on every request will break anything.

The setting is `output_config.effort` in the Claude API. Changing it can invalidate the messages portion of the prompt cache, and on some models the tool and system caches too. Since the cache runs `tools` → `system` → `messages`, those models can lose all three levels. Keeping one effort value for the whole review thread avoids this cause of invalidation.

The refactor is harmless for caching. Sending the default effort explicitly equals omitting it, so a request that leaves out `output_config.effort` and a request that states the default value don't differ in effort as far as the cache is concerned.